# Lab exercise: print a Claude reply from a C# console app on Amazon Bedrock

**Objective.** Send one message to Claude in Amazon Bedrock, the Messages API served on the `bedrock-mantle` endpoint, using the C# SDK. The AWS account needs Amazon Bedrock model access enabled for the model.

**Step 1.** Run `dotnet add package Anthropic.Bedrock`.

**Step 2.** Enter the program.

```csharp
using Anthropic.Bedrock;
using Anthropic.Models.Messages;

var client = new AnthropicBedrockMantleClient(new() { AwsRegion = "us-east-1" });

var message = await client.Messages.Create(new()
{
    Model = "anthropic.claude-opus-5-5",
    MaxTokens = 1024,
    Messages = [new UserMessageParam { Content = "Hello, Claude" }],
});

foreach (var item in message.Content)
{
    if (item.Value is TextBlock block)
    {
        Console.WriteLine(block.Text);
        break;
    }
}
```

**Step 3.** Answer the review questions.

1. *Which URL serves this region?* The pattern is `https://bedrock-mantle.{region}.api.aws/anthropic/v1/messages`, so `us-east-1` gives `https://bedrock-mantle.us-east-1.api.aws/anthropic/v1/messages`. It takes the same request body shape as the Claude API and streams with standard SSE.
2. *Is the model string specific to C#?* No. `anthropic.claude-opus-5-5` is written identically in cURL, Python, TypeScript and Go.
3. *Where does the region come from if `AwsRegion` is left out?* The client reads `AWS_REGION`. If that is unset too, it tries `AWS_DEFAULT_REGION`, as every SDK except Java does.
4. *How does Java differ?* It consults the environment only through `BedrockMantleBackend.fromEnv()`. That call uses the default AWS Region provider chain, which also looks at the AWS config file and EC2 instance metadata.
5. *What does the loop test?* It checks whether an item's `Value` is a `TextBlock`, prints the first one and stops.